# Meeting minutes: retiring the `quarter` tag key on Claude projects

**Background.** An organization owner archived the project tag key `quarter`. The group discussed cleanup through the Admin API for project tags (beta, header `ce-project-tags-2026-10-09`).

**1. Current state.** Ines reported that projects still show `quarter` values. The group confirmed this is expected: archiving leaves projects as they were, and the API continues to return their tags.

**2. Can stale values be corrected?** Kofi proposed changing `Q1` to `Q2` on a few projects first. Rejected, because a project can't receive a new value for an archived tag key, and the key's list can't take added values. Removing the value from a project is the change that remains available.

**3. Will the weekly sync break?** The sync resends each project's existing values. A value that a project already has can always be sent again successfully and changes nothing, whether the key or the value is archived. Ines noted the limit for archived values on active keys: they can't be set on a project that doesn't already have them.

**4. Who performs the removals?** In claude.ai, only people who can edit a project can set its tags, and nobody present edits all of them. An Admin API key with the project tag scopes works across the organization, private projects included, apart from projects that return a `404` error. Kofi warned that such a key can also remove the value of a tag key required on newly created projects, which people in claude.ai can change but not remove. The script will remove `quarter` only.

**5. Volume.** Each request names one project and counts toward the organization's Admin API rate limit.

**Action.** Kofi writes a paced removal job.